**Porting guide: web tool settings for a Claude Managed Agent, from Python to Java, PHP, C# and Go**

This Python SDK call creates an agent in Claude Managed Agents (beta header `managed-agents-2026-04-01`) on `claude-opus-5-6`:

```python
client = Anthropic()

agent = client.beta.agents.create(
    name="Research Agent",
    model="claude-opus-5-6",
    tools=[
        {
            "type": "agent_toolset_20260401",
            "configs": [
                {
                    "name": "web_search",
                    "allowed_domains": ["docs.example.com", "arxiv.org"],
                    "user_location": {
                        "type": "approximate",
                        "country": "US",
                        "timezone": "America/Los_Angeles",
                    },
                },
                {
                    "name": "web_fetch",
                    "blocked_domains": ["ads.example.com"],
                    "max_content_tokens": 50_000,
                },
            ],
        }
    ],
)
```

The first entry confines `web_search` to two sites and localizes its results with `user_location`. The second bars `web_fetch` from one host and uses `max_content_tokens` to cap the fetched page content placed in the context.

When you rewrite the call in another SDK, the names change case:

| Python | Java, PHP | C#, Go |
| --- | --- | --- |
| `allowed_domains` | `allowedDomains` | `AllowedDomains` |
| `blocked_domains` | `blockedDomains` | `BlockedDomains` |
| `user_location` | `userLocation` | `UserLocation` |
| `max_content_tokens` | `maxContentTokens` | `MaxContentTokens` |
| `allowed_hosts` (environment field) | `allowedHosts` | `AllowedHosts` |

C# and Go also capitalize the array that holds the entries, so `configs` becomes `Configs`.

Preserve the structure as well as the names. The two tools hold separate lists, which is why this agent can pair an allowlist for search with a blocklist for fetch. Merging them into one shared list during the port would change its behavior. Each entry uses one kind of list: the allowed list names the only hosts that tool can reach, and the blocked list names hosts it can never reach.